# Worked example: reading a plugin share response

An administrator at a Claude Enterprise organization asks whether a colleague's Plugin is shared with everyone. The tool for this is List Plugin Shares in the Plugins API, `GET /v1/organizations/plugins/{plugin_id}/shares`, which returns the shares given by the owner of a member-owned Plugin, newest grant first. Adding `?target_type=organization` narrows the result to shares with every member. The other two filter values are `rbac_group` and `organization_member`.

Suppose the `data` array of the response contains this share:

```json
{
  "granted_at": "2026-03-14T09:26:53.589793Z",
  "plugin_id": "plugin_01JyHfbRkZvD1gW7oTqXc3Ne",
  "target": {
    "type": "organization"
  },
  "type": "plugin_share"
}
```

The object is a `BetaPluginShare`, and its top-level `type` never varies from `plugin_share`. The inner `target.type` answers the administrator's question: `organization` means that every member is covered, so no further ID appears. Had the Plugin been shared with one RBAC Group, the target would have type `rbac_group` and include an `rbac_group_id`. For a single person, the type would be `organization_member`, accompanied by that member's `user_id`.

The timestamp calls for more care. `granted_at` records when the share was given, but changing a share's role in claude.ai re-grants it, and the field then shows the moment of that change. March 14, 2026 may therefore be either the day of the original grant or the day of a later role change, and the administrator cannot conclude that the share did not exist earlier.